A weather-routing service for cargo sailboats is relocating from the Claude API to Claude Models on Google Cloud (Anthropic managed). Its agent reconsiders the course after every forecast lookup, and the config names three models: Claude Opus 5.6, Claude Fable 5.2 and Claude Mythos Preview. What survives the move?

The behavior it relies on is interleaved thinking, Claude's reasoning between tool calls. Claude Models on Google Cloud (Anthropic managed) offers it in both the Messages API and Managed Agents, and its model list matches the Claude API's with one exception: Claude Mythos Preview is not listed.

So Claude Opus 5.6 and Claude Fable 5.2 carry over unchanged. The Claude Mythos Preview entry needs a replacement. If the team wants to stay in that family, Claude Mythos 5, 5.1 and 5.2 are all listed as available there for both APIs.